Archiving a claude.ai project doesn't put its cost labels out of reach. A script that checks or changes those labels can include archived projects with no special handling. In the Python SDK, the ordinary read call works when the ID belongs to an archived project:

```python
client = anthropic.Anthropic()

project_tags = client.beta.organization.apps.projects.tags.retrieve(
    "claude_proj_01KGp4eZNug9ri4kE35RSppq"
)
```

Setting values with `tags.update` works on it too. Both calls are project tag endpoints of the Admin API, a beta feature for eligible Claude Enterprise organizations.